**All my Claude Code sessions run in the cloud, yet several are absent from my monthly recap. What limits apply?**

Claude's monthly recap, shown on the Reflect page, reads cloud Claude Code sessions and cloud Cowork tasks, but it can miss some:

- If you ran many, only the newest are read, so older ones can be missing.
- For a long session, only the start is read, and in a few cases a long session is left out entirely.
- A session that couldn't be read when the recap was made can be missing.

Cloud sessions where Anthropic can tell Claude used a tool on your computer, phone or browser aren't included either.